On his second week at a logistics company, Owen hit something odd in Claude Code and wanted to tell someone about it. He typed `/feedback` and got back `/feedback is disabled by your organization's policy`. Assuming a glitch, he messaged the company's IT administrator.

The administrator explained that the message means what it says. An organization's policy can turn off three Claude Code commands: `/feedback`, `/bug` and `/share`. When a disabled command is run, Claude Code shows the same sentence with that command's name at the front:

```
/feedback is disabled by your organization's policy
/bug is disabled by your organization's policy
/share is disabled by your organization's policy
```

For Owen, the cause is the policy that his organization has set. For the administrator, these three lines are the ones to recognize when staff report that the commands will not run.